**Every turn fails after a `system.message` event**

If a session on a self-hosted Claude Managed Agents server received a `system.message` event and the inference provider refuses messages with the `system` role on that model, each subsequent turn of the session fails. The failures continue even once support is switched off again. Prevention is the remedy: confirm the provider's acceptance for that model first. Only then set `system_message_supported` to `true` in the model's `models.settings` entry, the field that lets its sessions accept such events.